Backend automation on Zoom calls for the Server-to-Server (S2S) flow, a SaaS app for the User flow, and a TV or kiosk without a browser for the Device flow, with Chatbot as the fourth. Mobile apps and single page apps use PKCE, Proof Key for Code Exchange. Picking the flow comes second, after preflight checks in `RUNBOOK.md`. Next come the token lifecycle (where refresh token rotation is a common pitfall), implementation, redirect URI fixes, token refresh and troubleshooting of errors 4700-4741. This ordering is the quick start path of the Zoom plugin's zoom-oauth skill (anthropics/knowledge-work-plugins).